`project_count` is an optional number on `design_project_statement_accepted`, the Compliance API activity recording that a member at a HIPAA organization, after being shown a statement, chose to move Claude Design projects to claude.ai artifacts. It gives how many projects were on the migration's list at the moment the member made that choice. The figure can be lower than what the member saw, because their page may have shown more projects. Where there was no list, the field is absent from the activity returned by `GET /v1/compliance/activities`.